A junior analyst has read every note in a workbook she inherited, yet she suspects that the author left important reasoning out. She can't list what is missing.

She can upload the file to Claude and ask for "anything important that isn't documented." In Claude Academy's inherited-spreadsheet example, that request on a SaaS revenue model turned up three items:

- `(Beginning + Ending)/2 * ARPU` (ARPU is average revenue per user) averages the customer count, because customers won mid-quarter bring only partial revenue. This was explained nowhere.
- Actual 2025 headcount points to the previous quarter's required number, modeling hiring delay. A comment noted the lag without saying why it matters for forecasting.
- `MAX(Operating Income, 0)` keeps taxes from going negative on a loss.